**Cutting off a member's Microsoft 365 access in Claude Desktop**

Ending a member's connector sign-in within minutes depends on two conditions in Claude for Government: Claude Desktop must be version 1.49585.0 or later, and Microsoft's Continuous Access Evaluation must apply. If either is missing, revoked sessions matter only after the current access token expires. The revocation is done in the Entra admin center. For members who signed in to the Microsoft 365 connector through the broker, taking the account off the device also works, using Company Portal on macOS or **Accounts > Access work or school** in Windows Settings.